Claude Platform on AWS, run by Anthropic and accessed with an AWS account, offers Amazon Bedrock customers earlier and broader feature access. New models and features are typically available the same day as on the Claude API, and more Claude API beta features can be used by sending the `anthropic-beta` header. Both advantages are subject to the platform's feature limitations. Migrating also brings code execution in Anthropic's managed sandbox.